Having used the multi-agent mode of the math-proof plugin before, a graduate student named Wen tries to put a numeric setting in front of her problem when she switches to the lighter mode, and the run stops at once.

That is the intended behavior of `/math-proof:solo`. It accepts only `DIR=path` before the problem, because round and wave settings belong to `/math-proof:siege`. The skill watches for any other leading token of the form NAME=value, where NAME is a word of two or more capital letters and underscores and value is a whole number. On finding one, it tells Claude to explain in one sentence that solo takes only `DIR=path`, to note that the problem can be given as a file path if the token is really part of the problem, and to stop. Wen can drop the token, or save the problem to a file and pass its path.